**Q: I'm a project manager with no coding background. Is it true that Respiro's founder found his management skills more useful than coding skills?**

Yes, that was Kostiantyn Vlasenko's experience as reported in Anthropic's May 1, 2026 profile. Before building his stress management app Respiro, he used Claude to automate work tasks such as Jira updates and posting meeting notes in Slack, and he had only recently started using the Claude Code CLI, the command-line interface. He quickly realized that his project management background mattered more than his coding skills. "I have a lot of experience managing real people," he said. "I realized this was the same thing, only managing agents inside my IDE, and I was really surprised how easy it was."